`deployment_run.started` is the first webhook to use when following a scheduled run in Claude Managed Agents. Record its `data.deployment_run_id`. A `deployment_run.succeeded` event with that same ID means that the run created its session. Next, fetch the deployment run to get its `session_id`, and subscribe to the session events to track the agent's work. Manual runs emit no `deployment_run.*` events.